**How can my backend find out which Anthropic programs cover one of my end customers?**

Retrieve that customer's Claude Platform user profile, the record that identifies their traffic, and look at `programs`. The C# and Go SDKs name the field `Programs`. It is keyed by program. For example, you'll find `cyber`, and `efs`, which stands for Enterprise Frontier Safeguards. In C# and Go those keys are `Cyber` and `Efs`.

Don't test whether a key is present. All user profiles carry the complete set of keys, so finding `efs` on a profile tells you nothing about whether that program applies. Read the value under the key, where a `status` of `active` means that it does.